Holding a subagent at a known version, say version 4 of a test writer, takes a roster entry with a version number in Claude Managed Agents (beta). Without a number, the same object form pins the version that is latest at coordinator save time, where the coordinator is the agent doing the delegating. The entry that offers both options in `subagents.predefined_agents` is the agent reference, `{type: "agent", id, version?}`. Both variants in Python, for existing agents `test_writer` and `reviewer`:

```python
"predefined_agents": [
    {"type": "agent", "id": test_writer.id, "version": 4},  # version 4
    {"type": "agent", "id": reviewer.id},                   # latest at save time
]
```